**Speeding up the first query by pre-warming the CLI**

An application that can absorb the cost of launching the Claude Code CLI ahead of time can make its first `query()` call about 20x faster, according to release 0.2.89 of the Claude Agent SDK for TypeScript. The speedup comes from warming the subprocess in advance. The function for this is `startup()`, which first appeared in 0.2.89 and entered the public TypeScript API alongside `WarmQuery` in 0.2.111.